A client that receives a URI in a Model Context Protocol (MCP) prompt message may need help understanding how to use the linked resource. Under the 2026-07-28 specification, such a URI arrives as a resource link (content type `resource_link`), which refers to a resource without embedding its contents. The help comes from metadata that resource links share with regular MCP resources, namely Resource annotations.